**Q: Does `call-list` scale the number of leads up for a big pipeline? And how does it settle ties?**

A: It doesn't scale. The `call-list` skill in Anthropic's Small Business plugin takes the ranking from `lead-triage`, the plugin's lead-scoring skill, and selects exactly `--n` leads whenever that many exist, regardless of pipeline size. `--n` is the argument for how many leads to surface, and it defaults to `5`. When leads tie, the skill prefers those with unanswered inbound signals. One case changes the ordering: if `lead-triage` reports flat scores, `call-list` presents that skill's CRM-fact ladder order instead and tells the owner that it has done so.